The domain allowlist of a Zoom App is configured in Marketplace -> Your App -> Feature -> Zoom App -> Add Allow List. This path is given by the architecture guide in the Zoom plugin's zoom-apps-sdk skill, in the anthropics/knowledge-work-plugins repository. The list set there holds the domains from which the Zoom client will load URLs for the app.